Some instructions need to govern a Claude conversation from its opening turn, such as a persona or an output language. In the Messages API, the place for these is the top-level `system` field, which sits ahead of every message. Opening the `messages` array with a content-carrying `{"role": "system"}` entry is not allowed. That message type, the mid-conversation system message, is offered on select Claude models for instructions that become relevant partway through a session.